`isRequiresAction()` is called on the stop reason of a Claude Managed Agents idle status event in the Anthropic Java SDK. A true result means the session is waiting on the client, so a tailing loop stays connected. Any other stop reason lets the loop exit. The idle event is not where paused calls are answered: each one is handled at its own tool call event. In this example `stream` comes from the beta method `client.beta().sessions().events().streamStreaming(session.id())`, and iterating it directly needs SDK 3.3.0 or later.

```java
for (var event : stream) {
    if (event.isSessionStatusIdle()) {
        if (!event.asSessionStatusIdle().stopReason().isRequiresAction()) break;
    }
}
```